Hobbyists chatting with an electronics-bench helper on Claude Fable 5.1 ask about a circuit, then solder for 20 minutes. By the time they return, the stack of datasheets in the prompt is billed as new input again.

A prompt cache keep-alive fits this case on Claude Fable 5.2, Claude Fable 5.1 and the Mythos counterparts. The app stays on the default 5-minute TTL (the cache entry's lifetime). While the user is idle, it re-sends the previous request shortly before the entry would expire, with two fields changed. In Python:

```python
keep_alive = {**previous_request, "max_tokens": 0, "stream": False}
```

Here `previous_request` holds the parameters of the last call. Requests with structured outputs (`output_config.format`) or inside a Message Batches request can't be reshaped this way. Those should use the 1-hour TTL:

```json
"cache_control": {"type": "ephemeral", "ttl": "1h"}
```